# Code review: returning results for Claude's browser use toolset

**Context.** The change adds handling for the browser use toolset in the Claude API. The new dispatcher selects a handler from the `name` of each `tool_use` block, and it produced this reply to a `navigate` call:

```json
{
  "role": "user",
  "content": [
    { "type": "text", "text": "Here are the results:" },
    {
      "type": "tool_result",
      "tool_use_id": "toolu_01",
      "content": [
        {
          "type": "document",
          "source": { "type": "text", "media_type": "text/plain", "data": "Page loaded" }
        }
      ]
    }
  ]
}
```

**Comment 1: dispatch on two fields.** Calls to members of the computer use and browser use toolsets carry `toolset_name`, set to `"computer"` or `"browser"`, while `name` holds the member tool, for instance `screenshot` or `navigate`. The dispatcher should look at `toolset_name` together with `name`.

**Comment 2: `toolset_name` is missing from the result.** A result for a member call has to repeat the value found on the `tool_use` block. The API rejects a member result that leaves it out.

**Comment 3: `document` is not allowed here.** Member results are limited to `text` and `image` blocks. Browser use results can add a single `browser_state` block, and the tab-management members return that block alone.

**Comment 4: the leading text causes a 400 error.** In a `user` message with tool results, the `tool_result` blocks come first and any text comes after all of them. This text adds nothing, so it can be dropped.

**Suggested revision:**

```json
{
  "role": "user",
  "content": [
    {
      "type": "tool_result",
      "tool_use_id": "toolu_01",
      "toolset_name": "browser",
      "content": [{ "type": "text", "text": "Page loaded" }]
    }
  ]
}
```